In mid-April 2025, a developer choosing among Java, Ruby and Go for a Claude API client would have found one stable official SDK and two in beta. Go had been in beta since March 31, when it left alpha, and Ruby since its April 9 launch. Both stabilized in May 2025, Ruby on the 21st and Go on the 22nd. The library that was already stable, as of March 31, 2025, was the Java SDK.